Browsing platform.claude.com leads to the prompt that Claude Fable 5.1 uses on claude.ai and in the Claude apps, because Anthropic publishes the Claude Fable 5.1 system prompt inside the Claude Platform documentation. The write-up of safety evaluations and deployment decisions has a different home. To read it, switch to Anthropic's site, www.anthropic.com, which hosts the system card shared by Claude Fable 5.1 and Claude Mythos 5.1.